A marketing analytics product runs agent-written scripts for many client brands, one container per session. The simplest launcher copies the dispatcher's entire environment into each container, and a reviewer flags the pull request.

The reviewer is right. In a self-hosted Claude Managed Agents environment, the dispatcher holds `ANTHROPIC_ENVIRONMENT_KEY`, the key generated in the Console for that environment. It gives access to every session in the environment, so it must not be passed into a per-session container. The worker inside doesn't need it, because it runs on `ANTHROPIC_WORK_SECRET` alone, the per-session credential taken from `work.secret`. That holds from `ant` CLI 1.32.0, Python SDK 1.5.0, TypeScript SDK 0.125.0 and Go SDK 1.72.0 onward. The launcher should inject a chosen list of variables, give the secret only to that session's container, and keep it out of logs.